**Updating `betas` on `anthropic_beta_tunnel_certificate`**

The `betas` list of `anthropic_beta_tunnel_certificate`, a resource of the Anthropic Terraform provider that manages a tunnel's CA certificate, holds extra values for the `anthropic-beta` header. When this list is the only thing that changes, the resource is updated in place. If the API stops accepting one of the listed values, correct the list and then run:

```shell
terraform apply -refresh=false
```